**Naming a tool inside `tool_choice`**

`{"type": "tool", "name": "send_email"}` is a `tool_choice` value for the Claude Messages API. Under it, Claude must call `send_email`. Calling a different tool, such as `create_invoice`, is not allowed, and neither is answering without a call. The `tool` type counts as forced tool use and returns a 400 error on Claude Fable 5.2 and 5.1, Claude Mythos 5.2 and 5.1, Claude Opus 5.6 and 5.5, and Claude Sonnet 5.6 and 5.5. Models outside that list, including Claude Opus 5, accept it unless manual extended thinking is enabled. In Python:

```python
tool_choice={"type": "tool", "name": "send_email"},
```